Several queued changes to one member or group can leave a Claude Enterprise organization with something not applied correctly after an admin syncs on demand. When an on-demand sync overlaps with background processing of identity provider updates, the newest change for each member or group is the one the organization uses. A second run may then be necessary, which means triggering another manual SCIM sync.